**Do Claude Managed Agents deployments accept a seconds field in cron? And can I pass an abbreviation like "PST" for the zone?**

Plan on five fields and a full zone name. A scheduled deployment (Managed Agents, beta), which starts agent sessions on a recurring schedule, takes a standard POSIX cron `expression` in the order `minute hour day-of-month month day-of-week`. The finest granularity is one minute, so there is no seconds field. The `timezone` is an IANA identifier, for example `"America/Los_Angeles"`.

```json
{
  "type": "cron",
  "expression": "30 7 * * 1",
  "timezone": "America/Los_Angeles"
}
```

That `schedule` means 7:30 AM every Monday in Los Angeles. If you aren't confident writing cron by hand, the Claude Console can generate expressions for you and validate ones you already have.